# Troubleshooting: Weak Results From a Prompt to Claude

**Symptom.** A prompt sent to Claude yields lower-quality output than you need.

**Where to look.** Read the prompt's first line and test it against two principles, clarity and directness. Both come down to simple language that leaves no room for ambiguity about what you want Claude to do. If you can read the line and still be unsure what the task is, it needs rewriting.

**Cause 1: the opening is vague.** A line like "I need to know about those things people put on their roofs that use sun - those solar panel things, I think they're called" gestures at a topic without assigning a task. Replace it with "Write three paragraphs about how solar panels work."

**Cause 2: the opening is a bare question.** The Claude Academy course on Claude with Google Cloud's Vertex AI starts one exercise from the weak prompt "What should this person eat?" Its clear and direct replacement reads "Generate a one-day meal plan for an athlete that meets their dietary restrictions."

**General fix.** Begin the prompt with a clear, direct statement that uses an action verb and explicitly defines the task. Opening this way sets Claude up for success and gives much better results right from the start.

**How large the improvement can be.** In the course's meal plan exercise, the evaluation score climbed from 2.32 to 3.92, and the change behind that jump was just the restructured opening line. Those figures belong to that one example.